**I forked my message thread with the SDK helper, changed the system prompt, and got a 400 from Claude Opus 5.6. Isn't forking the supported way?**

Forking is supported, but a fork keeps the conversation's `thinking` and `redacted_thinking` blocks. Changing `system` or `tools` through a new thread makes those existing blocks invalid, and the create request can return a 400. This applies to Claude Opus 5.6 and 5.5, Claude Sonnet 5.6 and 5.5, Claude Fable 5.2 and 5.1, Claude Mythos 5.2 and 5.1, and Claude Haiku 5.5.

With message threads (the beta Messages API feature for short-lived server-side conversations), the fix is to start the new thread from the old thread's `params`, removing every `thinking` and `redacted_thinking` block from `messages`. Claude Opus 5.6 then answers without that earlier reasoning.